**Which questions the Embat plugin covers**

Before a Monday meeting, a group controller named Idris needs three things: the latest treasury forecast, the state of reconciliation with the company's payment providers, and what two subsidiaries owe each other. He would like to type these as ordinary questions and get figures that belong to his own company.

The Embat plugin for Claude covers all three areas, according to its Claude marketplace listing. The listing names seven subjects that a user can query in plain language: cash, debt, treasury forecasts, accounting, PSP reconciliations, payments, and intercompany positions. Replies are, in the listing's words, "answered with your real numbers from Embat". Idris could write, "What are our intercompany positions?" and follow it with a question about PSP reconciliations. Because the plugin inherits his existing permissions, the replies are limited to data that he can already see.